A Claude-issued assertion in Enterprise Managed Auth (Claude Team and Enterprise plans) is an identity assertion, a signed JWT, that Claude itself issues and signs. Its issuer URL belongs to the customer's Claude organization and has this form:

```
https://identity.anthropic.com/issuers/<issuer-id>
```

The `<issuer-id>` differs for each Claude organization. It isn't the organization's ID.